**Q: I maintain an MCP server. What has to be in place before Claude Managed Agents can run our slow export call as an MCP Task?**

An MCP Task is a call that may outlast the usual time limit for an MCP tool and stay open for up to 24 hours. In Claude Managed Agents (beta, header `managed-agents-2026-04-01`), it has these requirements:

- The session has async tools.
- Your server supports the MCP Tasks extension.
- Your server supports protocol version `2026-07-28`.

The choice of which calls become MCP Tasks belongs to your MCP server. While the export runs, the agent is free to do other work, and the script that made the call receives the result when the MCP Task ends.